**Retry, replace the token, restore the key or escalate**

Waiting and retrying with the token you already have is the right response when MCP tunnel setup in Claude Enterprise returns 503. Getting a customer-managed encryption key turned back on resolves a 400 that cites the key as disabled or revoked. The Anthropic account team handles a 400 about the organization's configuration. A fresh setup token is what's needed when the setup log says `it has no credential`.